**Setup for the Compliance API's Purview labels beta**

The Compliance API's support for Microsoft Purview sensitivity labels, in beta for eligible Claude Enterprise organizations, needs no activation. Anthropic's Dec 9, 2026 changelog entry says "There's nothing to turn on" and adds that nothing has to be set up in Purview either. The reason it gives for the Purview side is that labels come from each uploaded file itself.